# Questions about designs, decks, and live artifacts in Claude Desktop on 3P

These answers apply to Claude Desktop on third-party (3P), where `chatSessionRetentionDays` and `taskSessionRetentionDays` delete idle chats and tasks automatically.

**Does my deck go when its chat is deleted?**
Yes, if `artifactsEnabled` is `true` at that moment, whether you or the app deletes the chat. The same holds for designs. One that is still in use, or that several chats changed, can stay.

**How do I keep a version?**
Use **Duplicate**. The copy isn't deleted with the chat and remains until you delete it.

**Are there other cases where one stays?**
On 20.24353.0 or later there are, and some last past the period. When you delete a chat, for example, the app keeps a deck you had worked on before the chat began, and a design shown in a remaining deck.

**What if a task made it?**
Designs and decks from a task, a home-screen conversation that is a task, or a Code session stay until you delete them. Automatic deletion of a task removes the task, its outputs, and its copies of attached files, but its live artifacts (interactive pages) stay.

**Two chats edited the same artifact. When does it go?**
On 20.3155.0 or later, automatic deletion removes it with the last of those chats, or later if it is still in use. Before 20.10192.0, an edit in a task or Code session doesn't keep it.

**And if I delete the original chat myself?**
On 20.3155.0 or later, the artifact stays if another chat, a task, or a Code session also changed it. If another chat did, automatic deletion can still take it with the last of those chats.